First upload or later update? That question decides which Claude Python SDK call fits a custom Agent Skill folder. With no Skill yet, you need an identifier to use as `skill_id`, and it comes back as `.id` from `client.skills.create`. With a Skill already in the workspace, you want another version of it, and the `.id` from `client.skills.versions.create` identifies that version rather than the Skill.

```python
from anthropic.lib import files_from_dir

client = anthropic.Anthropic()

# First upload: .id is the skill_id
dcf_skill = client.skills.create(files=files_from_dir("/path/to/dcf_skill"))

# Later update: .id is the version ID
update = client.skills.versions.create(
    skill_id=dcf_skill.id,
    files=files_from_dir("/path/to/dcf_skill"),
)
```